Every two seconds, a loop on an amateur observatory's laptop re-requests the activity of an agent that plans the night's targets. The astronomer wants a running feed in the terminal instead.

Claude Managed Agents offers a server-sent events (SSE) stream for each session, which delivers events over one open connection. With curl it is opened like this:

```bash
HEADERS=(
  -H "Content-Type: application/json"
  -H "x-api-key: $ANTHROPIC_API_KEY"
  -H "anthropic-version: 2026-10-21"
  -H "anthropic-beta: managed-agents-2026-04-01"
)

curl -N https://api.anthropic.com/v1/sessions/$SESSION_ID/events/stream \
  "${HEADERS[@]}"
```

The command uses the `-N` flag, and the path ends in `/events/stream`. The laptop's existing loop calls the same path without the `/stream` suffix, which is the GET request for polling events. On the stream, events such as `session.status_running`, `agent.message` and `session.status_idle` appear as `event:` and `data:` lines. The `anthropic-beta` header opts in to the Managed Agents beta.